`--mcp-config` is the flag through which the Claude Code Base Action (`anthropics/claude-code-base-action`) receives MCP configuration. It is written inside `claude_args`, the input whose arguments are passed directly to the Claude CLI. The flag takes either a path to a JSON file or the JSON as an inline string beginning with `{"mcpServers":`. With a file path, the step reads:

```yaml
- name: Run Claude Code with MCP config file
  uses: anthropics/claude-code-base-action@beta
  with:
    prompt: "Your prompt here"
    claude_args: |
      --mcp-config "path/to/mcp-config.json"
      --allowedTools "Bash(git:*),Read,Glob,Grep"
    anthropic_api_key: ${{ secrets.ANTHROPIC_API_KEY }}
```